**How Claude reaches SharePoint, OneDrive, Outlook and Teams**

A user who wants Claude to draw on files, messages and calendar information held in Microsoft's workplace applications can connect those applications to Claude directly. Anthropic named SharePoint, OneDrive, Outlook and Teams as the Microsoft tools that Claude works with when it described the link on October 16, 2025. That link is an MCP connector, called the Microsoft 365 connector for Claude.